**How to Index a Document for RAG in Python**

This procedure covers the first three steps of the retrieval-augmented generation (RAG) implementation in the Claude Academy course "Building with the Claude API". At the end, every section of a sample report is held in a vector store, ready to be searched. The names `chunk_by_section`, `generate_embedding` and `VectorIndex` come from the course's code.

**Prepare the file.** Download report.zip from the lesson's Downloads section, unzip it, and move report.md into the folder that holds your code. The file is a fictional report. The course's notebooks aren't available on Claude Academy.

**Split the report.** Read the file and pass its text to `chunk_by_section`, which divides the document into logical sections called chunks:

```python
with open("./report.md", "r") as f:
    text = f.read()

chunks = chunk_by_section(text)
chunks[2]  # Test to see the table of contents
```

**Embed the chunks.** An embedding is a numerical representation of text. One call produces embeddings for the whole list:

```python
embeddings = generate_embedding(chunks)
```

You don't need a separate call per chunk. The course's `generate_embedding` function handles a list of strings as well as a single string, and accepting a list makes batch processing more efficient.

**Fill the vector store.** Create a `VectorIndex`, pair each embedding with its chunk using `zip`, and add both:

```python
store = VectorIndex()

for embedding, chunk in zip(embeddings, chunks):
    store.add_vector(embedding, {"content": chunk})
```

The first argument to `add_vector` is the embedding. The second is a dictionary that keeps the chunk's text under the key `"content"`.